One employee shows up as two people in a veterinary clinic chain's Datadog dashboard. She changed her surname in spring, her email address changed with it, and the pipeline that matches Claude activity to staff records keys on email.

Activities from Claude Platform's Compliance API offer a better primary key: `user_id`. It is a stable, opaque identifier for the user account. The value is the same across every Compliance API endpoint and every activity payload, and a new email address or display name leaves it untouched.

The developer should switch the SIEM (security information and event management) join from `actor.email_address` to `actor.user_id`, matched against the identity provider's stable user identifier. Email remains a fallback for cases where no stable ID is available. Both fields are present when `actor.type` is `user_actor`, so the pipeline checks that value before reading either one.